**`anthropic.custom_tool_use <tool>`**

`anthropic.custom_tool_use <tool>` is the OpenTelemetry span for each use of a tool that your application defines and that a tool runner executes. It comes only from the Anthropic SDK. The Claude API has no counterpart: when the model asks to use a tool that the application runs, such as a custom tool, the API does not emit a tool span for it.